**Lab notebook: a caching trial on a Claude API document assistant**

*Hypothesis.* Every request repeats the same block of instructions, so caching it should make replies start sooner.

*Reasoning.* Time to first token (TTFT) is the delay between sending a request and the start of the response. It is the sum of a model-dependent floor and the time needed to read the uncached portion of the prompt. Caching shrinks the second part. The floor belongs to the model and stays.

*Method.* I timed the current setup and the cached version side by side in one run, on the same tasks and from the same client, because latency varies with traffic load and time of day.

*Observation.* The difference sat inside the noise, so the result is "can't tell". This is a known possibility: caching is not a guaranteed latency win, and its gain in seconds can be too small to see.

*Second observation.* I had been timing only TTFT, which ends as soon as the response starts, even when that first token is thinking. Our readers wait for time to first visible output, which ends at the first output a person or the application can use. These requests think before answering, and in that case the visible output can come many seconds after TTFT. The next run logs both.

*Gap in the trial.* The project has no eval, so I cannot say whether quality held. The timings above are marked "quality not checked". Running `/claude-api build-eval` builds an eval, and that comes before the next trial, since no latency lever on the Claude API counts as free, caching included.